Mei manages a fleet of workstations at a game studio, where some freelancers also work for other companies. She wants to predict which machines will run the commands her studio sets for Claude Code in the Enterprise Admin Console, such as `hooks` and `statusLine`.

The answer depends on each computer's managed settings. A computer whose managed settings name the studio's organization in `forceLoginOrgUUID` accepts its commands. A computer with no managed settings, or with managed settings that don't name the organization in that key, accepts them in a user account only if no other organization's commands ran in that account in the last 30 days.

Mei had considered listing the studio in `allowedAdminConsoleOrgUUIDs`, but that setting doesn't change this rule. For machines that must accept the studio's commands, she names the organization in `forceLoginOrgUUID`.